**Briefing: request and approval events for captions in the Zoom Windows Meeting SDK**

*Where this is documented.* The Zoom plugin is a partner-built Claude plugin published in Anthropic's knowledge-work-plugins GitHub repository. Its Windows Meeting SDK examples include `skills/meeting-sdk/windows/examples/captions-transcription.md`, a C++ guide to closed captions and live transcription.

*Prerequisites.* Code that uses these features needs `<meeting_service_interface.h>` and `<meeting_service_components/meeting_closedcaption_interface.h>`.

*The events.* The caption event interface, `IClosedCaptionControllerEvent`, has four callbacks that deal with requests. They fall into two pairs.

The first pair concerns live transcription:

```cpp
virtual void onRequestForLiveTranscriptReceived(
    unsigned int requester_id,
    bool bAnonymous
) override;

virtual void onRequestLiveTranscriptionStatusChange(bool bEnabled) override;
```

It is the host who receives `onRequestForLiveTranscriptReceived`, and it arrives when someone requests transcription, with a `requester_id` and a `bAnonymous` flag. `onRequestLiveTranscriptionStatusChange` is called when the request status changes.

The second pair concerns starting captions:

```cpp
virtual void onStartCaptionsRequestReceived(
    ZOOMSDK::ICCRequestHandler* handler
) override;

virtual void onStartCaptionsRequestApproved() override;
```

A request from someone to start captions triggers `onStartCaptionsRequestReceived`, which passes an `ICCRequestHandler*`. Approval of a caption request triggers `onStartCaptionsRequestApproved()`, which has no parameters.

*Main difference between the pairs.* The transcription request callback delivers an ID and a boolean, whereas the start-captions request callback delivers a pointer to a handler object and nothing else.